`stream.text_stream` yields the text of a Claude API response in the latest Python SDK, and both the loop over it and the `with client.messages.stream(...)` statement go inside `try`. The `except anthropic.APIStatusError` block receives errors that the API sends during the stream. It deals with the type `overloaded_error` and passes any other type on with a bare `raise`:

```python
client = anthropic.Anthropic()

try:
    with client.messages.stream(
        model="claude-opus-5-6",
        max_tokens=1024,
        messages=[{"role": "user", "content": "Hello, Claude"}],
    ) as stream:
        for text in stream.text_stream:
            print(text, end="", flush=True)
except anthropic.APIStatusError as e:
    if e.type == "overloaded_error":
        print("\nOverloaded:", e.api_message)
    else:
        raise
```